Claude Tag, the Claude app that works in Slack channels, isn't covered by Anthropic's Business Associate Agreement, so protected health information (PHI) posted within its reach calls for an incident response. That reach includes channels where Claude is turned on, every public channel of the connected workspace, and private channels Claude has been invited to. The first steps are to report the post to the organization's HIPAA privacy officer, follow the incident process, and delete the message in Slack. Deleting it there does not remove it from transcripts Anthropic has already stored.